Zoom's OAuth endpoints, as listed in the Team Chat preflight runbook of the partner-built Zoom plugin in anthropics/knowledge-work-plugins, are two URLs on the `zoom.us` host. The authorize URL is `https://zoom.us/oauth/authorize`, and the token URL is `https://zoom.us/oauth/token`. Confirming that an integration uses these addresses is the runbook's second check before deep debugging.